**I want a numbered pager (1, 2, 3…) for agents. Can I compute the `page` value for page 7 myself?**

You can't derive it. In Claude Managed Agents (beta), the `page` query parameter holds an opaque cursor, meaning a token the API issues and you hand back unchanged. It isn't a page number. Valid values come from an earlier response: copy its `next_page` to move forward, or its `prev_page` to move back where that field exists (currently only `GET /v1/sessions`).

Reaching the seventh page therefore means following `next_page` six times from the first response. Watch for `next_page` being `null` along the way: that value says no more results remain, so the list ended before the page you wanted.